**Three details to send before the connector is created**

Whoever set up the route on a Claude Enterprise MCP tunnel passes three things to an Owner (Owner or Primary Owner role): the connector URL, which authentication settings to choose, and an OAuth client ID if there is one. In the standard flow, the Owner clicks **Add** or **Add connector**, takes the custom connector option (type **Web**, when asked), supplies URL, name, and authentication settings, leaves **Tunnel OAuth configuration** off, and confirms with **Add**. The starting point in claude.ai is **Organization settings > Connectors**.